**Q: How do I authenticate a curl call that deletes a Managed Agents session on Claude Platform on AWS? All I have is AWS credentials.**

AWS credentials are what Anthropic's example for the beta Delete Session endpoint uses there. The request is signed with AWS SigV4, using three pieces: `--aws-sigv4` names the region and the `aws-external-anthropic` service, `--user` supplies the access key ID and secret, and the `x-amz-security-token` header carries the session token.

```bash
curl https://aws-external-anthropic.$AWS_REGION.api.aws/v1/sessions/$SESSION_ID \
    -X DELETE \
    -H 'anthropic-version: 2026-10-21' \
    -H 'anthropic-beta: managed-agents-2026-04-01' \
    --aws-sigv4 "aws:amz:$AWS_REGION:aws-external-anthropic" \
    --user "$AWS_ACCESS_KEY_ID:$AWS_SECRET_ACCESS_KEY" \
    -H "x-amz-security-token: $AWS_SESSION_TOKEN" \
    -H "anthropic-workspace-id: $ANTHROPIC_AWS_WORKSPACE_ID"
```

Success means the session has been permanently deleted.